The cloud administrator at a textile exporter receives a ticket: "Please grant the reporting job whatever it needs to read our Claude numbers." The company drafts product listings with Claude Models on Google Cloud (Anthropic managed), and the job reports both tokens and dollars.

Two IAM permissions are involved, one for each endpoint of the Usage and Cost Analytics API (beta). Token and request counts come from `/usage`, which requires `usageAnalytics.list`. Cost in USD comes from `/cost`, which requires `costAnalytics.list`. A job that calls both endpoints needs both permissions, while a token-only job needs just the first.

There is no Admin API key to issue in this setup. On Claude Models on Google Cloud (Anthropic managed), both endpoints are called through the organization-level base URL, and the job authenticates with Google Cloud credentials.